**If I run Copy Any Design on another company's site, won't my version end up with their photos, logo and text in it?**

WeInc says it won't. Its listing for the Copy Any Design plugin states, "Only the design is copied." WeInc names the things that are never taken from the other site: its words, photos, logos, names, sign-in or payment forms, and tracking code. WeInc also says that every page is checked before it is saved. What you receive is the other site's design, such as its grid, spacing and colours, rebuilt with your own name and words. One of the listing's example requests to Claude is "Use my own photos".